Ravi's mod has a `/sky` command that decorates the background of a Claude Code conversation. Users keep messaging him that it "did nothing," and he can't tell whether their setup can show the decoration at all.

The result of `$.theme.set`, the call that sets a backdrop in Claude Code v2.1.319 or later, tells him. It resolves with `isDrawn: true` when an app connected to the session reports that it draws backdrops. If not, `isDrawn` is `false` and `reason` gives the explanation. Backdrops appear in the Desktop app's Code tab, and the terminal doesn't draw them.

```javascript
on('command.run', { command: 'sky' }, async ($) => {
  const result = await $.theme.set({ backdrop: { scene: 'night-sky' }, overrideColorScheme: 'dark' })
  return result.isDrawn ? {} : { text: result.reason }
})
```

The `scene` form shown here needs v2.1.323 or later.